# How to Fetch a Week of Claude Token Usage in Python

These steps call the Messages Usage API, the token-level endpoint of the Claude Usage & Cost Admin API, using Python and the `requests` library.

**1. Get an Admin API key.** Obtain it from the Claude Console; it looks like `sk-ant-admin...`. Put it in an environment variable so that it stays out of your code and out of version control, and plan to rotate it regularly.

**2. Build the URL and headers.** Admin usage and cost requests are HTTP GET calls under `https://api.anthropic.com/v1/organizations`, and the usage path is `usage_report/messages`. Send three headers: `anthropic-version: 2023-06-01`, `x-api-key` holding the Admin API key, and `Content-Type: application/json`.

**3. Set the window.** Options travel as query parameters. For the last N days, end at the start of the current UTC day, begin N days before that, use `"1d"` as the `bucket_width` (the length of each interval of aggregated usage), and set `limit` to N. Write both timestamps in UTC with the pattern `%Y-%m-%dT%H:%M:%SZ`.

**4. Send the request.**

```python
import os
from datetime import datetime, time, timedelta
import requests

days_back = 7
end_time = datetime.combine(datetime.utcnow(), time.min)
start_time = end_time - timedelta(days=days_back)

response = requests.get(
    "https://api.anthropic.com/v1/organizations/usage_report/messages",
    headers={
        "anthropic-version": "2023-06-01",
        "x-api-key": os.getenv("ANTHROPIC_ADMIN_API_KEY"),
        "Content-Type": "application/json",
    },
    params={
        "starting_at": start_time.strftime("%Y-%m-%dT%H:%M:%SZ"),
        "ending_at": end_time.strftime("%Y-%m-%dT%H:%M:%SZ"),
        "bucket_width": "1d",
        "limit": days_back,
    },
    timeout=30,
)
response.raise_for_status()
usage = response.json()
```

Changing `days_back` moves both `starting_at` and `limit`, so the number of buckets requested matches the number of days covered.